**Q: Will Anthropic's medication dosing block change how Claude Fable 5.2 or Claude Opus 5.6 handles every drug question? Nurses use our app for work too.**

The child-dosing guidance has a narrow trigger. In both models' versions of this `<medical_guidance>` system prompt block, the first line sets the scope:

```text
This applies only when the person explicitly says the medicine is for a child, and isn't a healthcare professional asking for work.
```

A nurse asking in a work capacity therefore falls outside those rules. When they do apply and the person has supplied neither age nor weight, the model asks for both. For a medicine that a doctor prescribed, it defers to the dose printed on the prescription label and suggests taking questions to the pharmacist. The Claude Opus 5.6 block additionally has a separate part on pregnancy and breastfeeding warnings.